**Q: Deleting a user profile in the Claude API: where does the ID go, and what does it look like?**

It goes in the URL path. The Delete User Profile endpoint, part of the beta section of the Claude API reference, has a single path parameter, `user_profile_id`. It is a string holding the ID of the profile that you want to delete, in the form `uprof_...`. For a profile with the ID `uprof_011CZkZCu8hGbp5mYRQgUmz9`, the request line is:

```
DELETE /v1/user_profiles/uprof_011CZkZCu8hGbp5mYRQgUmz9
```

Before you send it, make sure that your application has stopped sending that profile's ID.